# The AI Companion Controller in the Zoom Meeting SDK for Windows

Anthropic's knowledge-work-plugins repository on GitHub contains a Zoom plugin under `partner-built/zoom-plugin`. One of its Zoom Meeting SDK for Windows examples covers AI Companion, Zoom's set of AI-powered meeting features. The central object in that example is `IMeetingAICompanionController`, which provides what the example calls Level 3 sub-helpers: interfaces fetched from the controller, each serving a feature. The two features are Smart Summary and AI Query.

The controller has three getters. `GetMeetingSmartSummaryHelper()` returns `IMeetingSmartSummaryHelper`, the legacy smart summary API, which is deprecated. `GetMeetingAICompanionSmartSummaryHelper()` returns `IMeetingAICompanionSmartSummaryHelper`, the current interface for AI-powered meeting summaries. `GetMeetingAICompanionQueryHelper()` returns `IMeetingAICompanionQueryHelper`, also current, which handles AI Q&A about meeting content.

Every helper is reached by the same route. The path begins at `IMeetingService`, where `GetMeetingAICompanionController()` yields the controller, and the helper's getter is then called on that controller. The plugin's example tests each pointer for null and returns early when either one is missing.

AI Query illustrates the pattern. The feature lets users ask questions about what a meeting contains and receive AI-generated answers, and its helper is obtained in two steps:

```cpp
IMeetingAICompanionController* aiCtrl = meetingService->GetMeetingAICompanionController();
if (!aiCtrl) return;

IMeetingAICompanionQueryHelper* queryHelper = 
    aiCtrl->GetMeetingAICompanionQueryHelper();
if (!queryHelper) return;
```

Here `meetingService` points to the `IMeetingService`. Code for Smart Summary differs only in the second step, where the helper type, getter and variable name change.